Tomás, an account manager, notices that Monday's and Tuesday's call transcripts arrived in the project channel with no notes under them. The recorder still includes @Claude in each post. When Tomás tags Claude himself, it answers.

That pattern matches Claude Tag with Respond automatically turned off for the channel. In that state Claude replies only when a person tags it, and posts from the call recorder are ignored. They remain ignored until someone in the channel switches Respond automatically back on. Tomás has two choices. He can turn the setting on again so that Claude resumes picking up the recorder's transcript posts that tag it, or he can leave it off to keep the channel quiet and tag Claude personally whenever he wants a reply.